**Disabling refusal retries or dropping the credit token: which list to clear**

To stop a Claude SDK from retrying refusals altogether, give the beta client-side refusal fallback middleware a fallback list with no entries. That switches it off. A different goal, sending requests with none of the middleware's betas attached, has a side effect: refusals then arrive without a credit token. That second outcome comes from passing an empty list as `betas`, which is possible in Ruby, Java, C#, TypeScript and Python only.